For a cutoff that you can later reverse, disable your encryption key or take away Anthropic's access to it, and don't delete it. Deletion leaves Claude data that Anthropic can't recover, while a disabled key can be turned back on, or access restored, to return it to In use. Two costs remain: nothing retries the requests that failed, and retention periods keep running throughout. In Claude's customer-managed encryption keys (CMEK), this reversible condition, where requests fail, is called Unavailable.